**Q: To test whether allotropy supports a vendor, I just call `get_parser` and treat an exception as a no. Have I got that right?**

You have. That is the check shown in the reference for the instrument-data-to-allotrope skill, part of the Bio-Research plugin in Anthropic's knowledge-work-plugins repository. Import `get_parser` from `allotropy.parser_factory`, then call it inside a try/except block with a value of the `Vendor` enum, which identifies instruments and comes from the same module. If the call succeeds, the code prints that the vendor is supported. If it raises an exception, the code reports it as not supported and prints the error. Here the vendor is the Beckman Coulter Vi-CELL BLU:

```python
from allotropy.parser_factory import Vendor
from allotropy.parser_factory import get_parser

try:
    parser = get_parser(Vendor.BECKMAN_VI_CELL_BLU)
    print("Supported!")
except Exception as e:
    print(f"Not supported: {e}")
```